**Is this a bug? Saving an attestation in claude.ai fails whichever value I pick**

*New admin here. On the Security posture page I tried renewing an attestation unchanged, then tried a different value. Both attempts were refused with a message about the comment. Should I file a bug?*

The refusal is intentional. The Security posture page in claude.ai blocks the save on purpose when saving might delete a comment that is hidden from you. Your choice of value plays no part in it: selecting another value and renewing with the same value are refused in the same way.

What you do next depends on the message. If it says the page no longer shows the comment for your organization, contact your Anthropic account team. If it says a comment couldn't be loaded, reload and try again. Don't clear the attestation in either case, because clearing deletes its comment permanently.